Eleven is the number of partner connectors that Anthropic's changelog announced for financial advisors using Claude. The announcement named two locations for them. One is the connector directory, where all eleven are listed. The other is a plugin that includes the full set of eleven, and that plugin is called Claude for Financial Advisors.